OpenTelemetry tracing is supported in the Anthropic Go SDK. When your Go application registers an OpenTelemetry tracer provider, the SDK emits a span for each request that it sends. The registered provider is the condition for this behavior, and the resulting spans can be sent on to your observability platform.